A trivia game sends Claude Sonnet 5.5 easy questions like capital cities, and players notice a pause while the model reasons before replying. The developer has been adding "answer quickly" to every prompt. The Claude Messages API offers the effort parameter, which sets how many tokens Claude spends on a response. Higher levels make Claude more inclined to think and make that thinking longer. Lower levels let it bypass thinking altogether when a problem is simple, which suits these questions. In the Python SDK, the change is adding `output_config={"effort": "low"}` to the `client.messages.create` call. Skipping is possible at low effort rather than guaranteed. Effort still matters on turns with no thinking, because it applies to every output token, including text and tool calls, and works whether thinking is active or not.